**Q: I haven't hooked our CRM up to Claude yet, so I assume a plugin is useless to me until I do. Right?**

That assumption is mistaken. A Claude plugin works without connectors, which are the components that link Claude to your tools. In the meantime, you can upload the data manually or describe the situation in your prompt.

What a connector adds is direct access. With your CRM connected, Claude can pull what it needs in the middle of a workflow and write results back. You also control where it looks: depending on the workflow, you can direct Claude to search broadly across a connected tool or to check one specific place. Plugins are available on all paid Claude plans.